**Q: An Owner asked me why the MCP tunnel install in Claude Enterprise wants a "setup token" and how risky it is to hand over. What do I tell them?**

Tell them it automates the certificate work. The tunnel stack's proxy, `mcp-proxy`, needs a server certificate from a certificate authority (CA) that the tunnel trusts. The stack's setup component creates both the CA and that certificate, then uses the Owner's setup token to add the CA to the tunnel through the tunnel certificate API, which is in beta.

There are two things for them to weigh. Whoever holds the setup token can add or revoke a CA on the tunnel, so it should reach you through your organization's secrets manager. This option also leaves the CA key in the deployment.